# The invention-intake skill: a screen, not an opinion

`invention-intake` is a skill in the ip-legal plugin, also titled the IP Counsel Plugin, which Anthropic publishes in the GitHub repository anthropics/claude-for-legal. Its instructions live in `ip-legal/skills/invention-intake/SKILL.md`, and users run it with the command `/ip-legal:invention-intake`. It is meant for the moment when an invention disclosure comes in and needs triage among three paths: pursuing a prior-art search and patent counsel review, investigating further, or declining.

The skill draws a firm boundary around its own output. It calls the result "a first-pass screen by a non-specialist, not a patentability opinion," and it instructs Claude to say so at the top of every output, with the words "Do not drop it, do not soften it." Three activities are outside its scope: running a prior-art search, assessing what is in the art, and constructing claims.

By the skill's own account, a patentability opinion needs three things. These are a prior-art search, full claim construction, and the judgment of a registered patent attorney or agent. The search is treated as a separate step that follows the screen.

This boundary limits what the screen may conclude. Claude is told never to say that an invention is "patentable." The permitted findings are narrower:

- The invention passes the initial screen and warrants a prior-art search and review by a registered practitioner.
- More information is needed.
- The invention hits a disqualifier.

Where Claude is uncertain about a point, the instruction is to flag it, so that a registered patent attorney or agent makes the decision.